**Is 300k batch output an Opus-only perk?**

*We use the long-output beta with Claude Opus 5.5. I'd like to try a smaller model for some jobs but figured they'd be excluded.*

Sonnet and Haiku models are included. On the Message Batches API, the `output-300k-2026-03-24` beta header allows up to 300k output tokens on Claude Opus 5.5 and on these models:

- **Opus:** Claude Opus 5, Claude Opus 4.8, Claude Opus 4.7, Claude Opus 4.6
- **Sonnet:** Claude Sonnet 5.5, Claude Sonnet 5, Claude Sonnet 4.6
- **Haiku:** Claude Haiku 5.5

Keep the conditions in mind when you switch. The feature is in beta, needs that header, and belongs to batch requests. The synchronous Messages API limit on Claude Opus 5.5 and Claude Haiku 5.5 is 128K tokens.